**Telling Claude which tools read, add or delete**

A library's IT lead, Fatima, has three tools on her MCP server: one searches the catalog, one places a hold, and one cancels a hold. She has been writing "please ask first" into descriptions to mark the risky ones.

Annotations are the proper way to mark this. They are labels on a tool that say whether it changes data, so Claude can decide when to ask the person to confirm, and every tool should have them. In version 2 of the MCP Python SDK, the search gets `ToolAnnotations(read_only_hint=True)`. Placing a hold gets `read_only_hint=False`, which tells Claude the tool changes data, so Claude may ask for confirmation each time, plus `destructive_hint=False`, since it only adds new data. Cancelling deletes existing data, as a tool that edits or deletes does, so it gets this:

```python
ToolAnnotations(read_only_hint=False, destructive_hint=True)
```